# Finding the scope for a Zoom meeting report

Reporting on a Zoom meeting's details, participants, polls, Q&A, survey or activities calls for a different granular OAuth scope in each case, according to the partner-built Zoom plugin for Claude (anthropics/knowledge-work-plugins) and its `granular-scopes.md` file. Detail reports map to `report:read:meeting`, participant reports to `report:read:list_meeting_participants`, and poll reports to `report:read:list_meeting_polls`. The Q&A report maps to `report:read:meeting_qna`, the survey report to `report:read:meeting_survey`, and the activities report to `report:read:meeting_activity_log`. All six take either `:admin` or `:master` at the end:

```
report:read:meeting_activity_log:admin
report:read:meeting_activity_log:master
```